**True or false: five claims about Claude code execution pricing**

The code execution tool gives Claude a sandboxed container for Bash commands and file operations. Claims 1 to 4 assume a Claude API request that includes neither `web_search_20260209` nor `web_fetch_20260209`, nor a later version of either, so the tool is billed by execution time.

**1. The free allowance is granted per container.**
False. The 1,550 free hours belong to the organization and are granted each month. The per-container wording applies to the overage rate.

**2. An organization billed for 1,650 hours in a month owes $5.00 for execution time.**
True. The first 1,550 hours are free, and the remaining 100 hours cost $0.05 USD per hour, per container. Token usage is tracked separately.

**3. A request with an attached file incurs no execution time if Claude answers without running code.**
False. Included files are preloaded onto the container, so the time is billed whether or not the tool is called.

**4. Moving requests to the Messages Batches API changes the price of code execution calls.**
False. The tool is allowed in batch requests, and its calls are priced exactly as they are in regular Messages API requests.

**5. Adding `web_search_20260209` to a request removes the execution-time charge.**
True. With that tool, `web_fetch_20260209`, or a later version of either in the request, code execution carries no additional charge. Input and output tokens are still billed at standard rates.